**Q: The Claude Console won't let me publish my Linked billing app after I edited a setting. What am I missing, and what comes after?**

Check the app's tabs for unsaved changes, because the Console blocks publishing until you save them. Then click **Submit for review** on the app's page. A dialog box opens, and you complete whichever of these steps it displays:

1. **Prove your domain:** add the TXT record to your DNS, click **Check**, and click **Continue** when the domain reads **Proven**.
2. **Include your connectors:** decide whether to submit connectors with the app's review.
3. Terms checkbox: select it to accept the Linked Billing Beta Terms, which the dialog box calls the Linked Billing Terms.

Finish by clicking **Submit for review** a second time. Linked billing is in beta as part of Claude Platform OAuth.